The two Claude Approvals starter policies, "Let Claude approve when Code Review passes" and "Keep two people on each change", both require two people on any change under `.claude/`. The policy file `.claude/approvals.yml` sits in that folder, so it falls under the same rule. For this reason, a GitHub repository needs two people with write access before it enforces either policy. Claude Approvals is the pull request check that reports who still has to approve.